A Verification Portal enrollment link lets an end customer of your Claude-based platform link their user profile to their own Anthropic organization so that approved Anthropic programs can apply. You can skip creating one in two cases. The first is when none of your end customers needs an Anthropic program, such as the Cyber Verification Program, through your platform. The second is when Anthropic has not enabled the creation of enrollment links for your organization.